**Archiving a federation rule from a shell**

No request body is needed to archive a federation rule from the command line, so the curl call sets `Content-Length: 0`. The rule's ID goes in the URL, and an `org:admin` OAuth access token, never an Admin API key, goes in the `Authorization` header, even though the variable below is called `$ANTHROPIC_API_KEY`. The `anthropic-version` line can be left out.

```bash
curl https://api.anthropic.com/v1/organizations/federation_rules/$FEDERATION_RULE_ID/archive \
    -X POST \
    -H 'Content-Length: 0' \
    -H 'anthropic-version: 2026-10-21' \
    -H "Authorization: Bearer $ANTHROPIC_API_KEY"
```

This command invokes Archive Federation Rule in the Claude API.